**Sample change policy: how much sign-off each edit needs**

This sample policy sorts edits to a self-hosted Claude Managed Agents server by what they put at risk. The tiers are one team's choice, and the behavior behind them is the server's.

**Tier 1: one reviewer.** Example: `console.serve` (variable `CMA_CONSOLE__SERVE`), which controls whether the server serves the console and defaults to `true`. Edit the settings file, restart, and check that the server started.

**Tier 2: evidence attached.** This covers the capability fields of a `models.settings` entry, which state what a model accepts. `fast_supported` is for `speed: "fast"`, `inference_geo_supported` for `inference_geo`, `forced_tool_choice_supported` for a request forcing one tool, and `effort_supported` for an effort level. The author shows why each value is correct.

**Tier 3: proof before merge.** The fifth capability field, `system_message_supported`, lets sessions on the model accept `system.message` events. A rollback doesn't repair a mistake. If the inference provider refuses a `system`-role message on that model, each session that received the event fails on every later turn, even once the field reads `false`. Approval of `true` requires confirmation that the provider accepts such a message on that model.

**Tier 4: scheduled window.** A new memory limit for `cma-server` in `docker-compose.yml` requires recreating the container:

```bash
docker compose up -d --force-recreate cma-server
```

The window opens when sessions are idle and their sandboxes have stopped, which protects running sessions and unsaved memories. The operator uses a terminal free of `ANTHROPIC_`, `CMA_`, `SSL_CERT_`, and proxy variables, and repeats the `COMPOSE_FILE` value or `-f` options that started the stack. The window closes when `docker compose ps cma-server` reports `healthy`.